What should you have ready to register an AWS KMS key with Claude? Bring a display name for it and the key's ARN, copied from AWS. You type the name into **Display name**, pick **AWS KMS**, click **Continue**, put the ARN in **KMS key ARN**, and finish with **Add**. Be sure of the key on Claude Enterprise, where adding it is irreversible. Both Claude Platform and Claude Enterprise open this customer-managed encryption key (CMEK) dialog from **Add key**.